A freelancer maintains two Zoom apps for the same client, one of each app type, and has two sets of credentials with different names. He needs to know which value goes where when signing a live-stream connection.

The answer for Zoom RTMS depends on the app type, according to the RTMS guide in the partner-built Zoom plugin (anthropics/knowledge-work-plugins). With a General App, `clientId` is the OAuth Client ID and `clientSecret` is the OAuth Client Secret. With a Video SDK App, `clientId` is the SDK Key and `clientSecret` is the SDK Secret. The two play separate roles: `clientId` opens the signed message, and `clientSecret` is the HMAC-SHA256 key.

```javascript
const message = `${clientId},${idValue},${streamId}`;
const signature = crypto.createHmac('sha256', clientSecret)
  .update(message)
  .digest('hex');
```

Here `idValue` is `meeting_uuid` for meetings and webinars, or `session_id` for Video SDK.